Setting an API key or a request header on a Claude API client in Go takes two packages from the Anthropic Go SDK. The client constructor lives in package `anthropic`, imported from `"github.com/anthropics/anthropic-sdk-go/v2"`. The functions that configure the client, including `WithAPIKey` and `WithHeader`, live one level deeper, in `"github.com/anthropics/anthropic-sdk-go/v2/option"`.

```go
import (
    "github.com/anthropics/anthropic-sdk-go/v2"
    "github.com/anthropics/anthropic-sdk-go/v2/option"
)

client := anthropic.NewClient(
    option.WithAPIKey("your-api-key"),
)
```